Among the beta Model Context Protocol (MCP) helpers in the Anthropic TypeScript SDK, `mcpMessages()`, `mcpResourceToContent()` and `mcpTools()` react differently to a value that the Claude API doesn't support. The first two throw `UnsupportedMCPValueError` to the calling code. With `mcpTools()`, the problem is reported to Claude: if a converted tool returns an unsupported value, `anthropic.beta.messages.toolRunner()`, the method that runs tools and passes their results back, sends Claude a tool result marked `is_error: true`. Resource links and unsupported MIME types are examples of such values.